A developer who wants Claude Code to follow their standards consistently, after explaining those standards only once, can learn the method from Claude Academy. The method is skills: written guidance that Claude Code picks up by itself whenever a request fits. The Claude Academy course that covers this approach is titled "Introduction to agent skills".